`GetMemoryStore` and `UpdateMemoryStore` govern the contents of a memory store on Claude Platform on AWS. The first IAM action authorizes listing and reading memories under `/v1/memory_stores/{id}/memories` and memory versions under `/v1/memory_stores/{id}/memory_versions`. The second authorizes creating, updating and deleting memories, plus redacting a version with `POST /v1/memory_stores/{id}/memory_versions/{id}/redact`. Because memory deletion belongs to `UpdateMemoryStore`, granting `DeleteMemoryStore` does not authorize removing an individual memory.